`BetaManagedAgentsDeploymentPausedReasonErrorObject` is the error that triggered an auto-pause of a Managed Agents deployment, as defined in the Claude API's beta Deployments API. It matches the `error.type` of the run that failed. The type is a union of 14 variants, among them environment archived, agent archived and environment not found.

```text
BetaManagedAgentsDeploymentPausedReasonErrorObject = BetaManagedAgentsEnvironmentArchivedDeploymentPausedReasonErrorObject or BetaManagedAgentsAgentArchivedDeploymentPausedReasonErrorObject or BetaManagedAgentsEnvironmentNotFoundDeploymentPausedReasonErrorObject or 11 more
```